**Fewer cases than expected in the newest round**

When the latest round in a lite hill-climb report lists fewer cases than the eval contains, a likely cause is a build made while the eval runner was still working. A smaller count is the only clue that `build-report-lite.mjs` gives. The scores in that row cover just the finished cases, so the report should be held back and rebuilt after the runner exits. In the full viewer for `/claude-api hillclimb`, `build-report.mjs`, the same situation is labelled outright with a partial `N/M cases` badge.